**`awsCredentialExport`: when it runs and when to use it**

`awsCredentialExport` is a Claude Code setting for Amazon Bedrock whose command supplies AWS credentials. Claude Code runs it at session start and again on each credential reload. Expiry is not a precondition: the command runs even when the credentials in your AWS default credential provider chain are still valid. Choose this setting when your Amazon Bedrock account requires cross-account credentials that differ from the ones the default provider chain would resolve.